**Do Claude Code managed settings only kick in after the HIPAA configuration is applied? And what can they control?**

They don't wait for it. Managed settings, which your organization deploys for Claude Code, apply whether or not the HIPAA configuration (a Claude Enterprise organization setting) is in effect. For this setup they can do three things: direct developers to sign in with a Claude Enterprise account, block cloud providers and gateways, and set how many days every computer keeps local session data.

Anthropic recommends deploying them before the configuration is applied. Ask developers to back up their local work before you deploy, and remember that settings deployed to computers don't reach cloud sessions.